**`putAdditionalBodyProperty` is the only way I know to add custom JSON in the Anthropic Java SDK. What do nested classes like `Metadata` use?**

Nested header, query parameter and body classes have their own method, `putAdditionalProperty()`. Call it on the nested builder, then pass the built object to the params builder. The undocumented properties can be read later from the nested object with `_additionalProperties()`:

```java
Metadata metadata = Metadata.builder()
    .putAdditionalProperty("secretProperty", JsonValue.from("42"))
    .build();

MessageCreateParams params = MessageCreateParams.builder()
    .maxTokens(1024L)
    .addUserMessage("Hello, Claude")
    .model(Model.CLAUDE_OPUS_5_6)
    .metadata(metadata)
    .build();

System.out.println(metadata._additionalProperties());
```

`Metadata` is in `com.anthropic.models.messages`, and `JsonValue`, the SDK's class for a JSON value, is in `com.anthropic.core`. The security rule for all `putAdditional` methods applies here as well: pass only trusted input data.